Patrons of a board-game rules assistant want fuller, more playful explanations. The developer keeps raising the effort level on Claude Mythos 5.2, expecting longer replies, yet the answers stay about the same size.

Effort is the wrong control for this goal. On Claude Mythos 5.2 and Claude Fable 5.2, effort governs thinking depth, latency and cost, and it barely changes how long the replies are. Reply length and tone are changed through the prompt.

The developer should leave `output_config.effort` at whatever level the task needs and describe the wanted reply in words, for example: "Explain the rule in three or four paragraphs, in a lighthearted voice, with one worked example turn." The same holds in the other direction: shorter replies from either model come from asking for them in the prompt.